**Decision guide: is this Claude API eval result safe to act on?**

An eval reports that a revised system prompt beats the current one. Work through these questions before shipping the change.

**Did the eval exercise the real application?** If the runner builds its own version of the model call, it is silently measuring another setup; route it through the app's real entry point. Then diff five things against production: system prompt, tool definitions, model version, sampling parameters and scaffolding. Resolve the differences and run again.

**Were the controls run?** Ahead of its first full pass, the pipeline should have processed an oracle and a null baseline. An oracle is the set of reference answers or a variant expected to score near 100%. A null baseline is empty output, a constant answer or the majority class. If neither was run, spend the few minutes now, as the pair exposes most wiring bugs.

**What did the controls show?**
- The oracle failed: repair the harness or the grader, the component that assigns scores.
- The null baseline passed: tighten the grader, which is too lenient.
- The oracle passed and the null baseline failed: continue.

**Did the grader change between the two runs?** If so, stop, because scores on either side of a grader change cannot be compared. To keep results reproducible, version the grader with the case set, pin dependencies and specify the environment.

**Is the gap larger than the noise?** With one rep (one trial per case) there is no error bar and no answer. Run multiple reps and report intervals. A gap smaller than the spread between repeated runs is not a meaningful difference.